**One lead, start to signature, with the Zapier for Sales plugin**

The Claude marketplace listing for the Zapier for Sales plugin says it can text new leads within minutes, log Plaud, Fathom and Fireflies call notes to the CRM (the system that holds a team's contacts and deals), create deals when a Calendly meeting is booked, and track PandaDoc and Docusign proposals. The sequence below follows an imagined rep who uses HubSpot and shows which component covers several of those stages.

**Before any leads arrive.** The `sales-setup` component sets up Zapier for a rep or a team by connecting the CRM, phone and calendar, and then shows today's leads or bookings. HubSpot is one of its five listed CRMs, with Follow Up Boss, Salesforce, Pipedrive and Close.

**A new lead comes in.** With `new-lead-follow-up`, the lead gets a text or email within minutes, sent through Quo, Twilio, RingCentral or the CRM. The component also creates follow-up tasks through Zapier in Follow Up Boss, HubSpot or Pipedrive, and it can run once or for every new lead.

**The lead books a meeting.** A new booking in Calendly, Chili Piper or SavvyCal is handled by `meeting-booked`. Working through Zapier, it creates or updates the CRM deal, assigns an owner, alerts Slack and preps the rep with account context.

**The proposal goes out.** The rep says "send the proposal", a request meant for `proposal-tracking`, which sends and tracks PandaDoc and Docusign proposals through Zapier. Asking about "contract status" is another request that this component is meant for.

**The proposal is signed.** The same component creates Stripe invoices once proposals are signed, and it alerts the rep in Slack.